# Design note: a read-only toggle for an agent built on the Claude Agent SDK

**Requirement.** Users of our app can switch the agent to read-only mode, or edit its configuration, while a session is running. Claude has to learn of the change in that same session.

**Rejected: swapping `systemPrompt` on resume.** On Claude Code v2.1.265 or later, the system prompt is recorded by default at a session's first request and reused until compaction. A different `append` or custom prompt supplied with `resume` or `continue` goes unseen on the next turn and takes hold only after the session is compacted or a new one starts. (Recording is off in bare mode outside cloud sessions unless `snapshot: true` is set, and before v2.1.268 sessions that don't fetch feature flags rebuilt the prompt every time.)

**Rejected: `snapshot: false` in production.** Turning recording off would let the new prompt through, at two costs. The request after resuming with a different prompt couldn't reuse the session's prompt cache. If the API enforces preserved thinking, Claude would also lose its thinking from earlier turns. Recording therefore stays on.

**Chosen: send the change in the conversation.** The SDK offers two routes, in TypeScript and in Python:

1. **The next user message** can include the new instructions.
2. **A hook callback** on `UserPromptSubmit` or `PostToolUse` can return `additionalContext`.

For the hook route, the text is written as a statement of fact, for example:

```text
The workspace is now read-only
```

The SDK inserts it into the conversation at the point at which the hook fired. The recorded system prompt remains exactly as it was on the first request.